Spotify made Sonnet 4.5 its new default model "because it currently leads on the metrics that matter for fleet-wide engineering at scale," a judgment made at the time of Anthropic's Spotify case study. Over the preceding six months Claude had become the company's model of choice, on the grounds that it had consistently performed strongest on large-scale code transformation work. Both assessments are Spotify's own and come from its Chief Architect and VP of Engineering, Niklas Gustavsson.